Lukas is laying out the main file of a Model Context Protocol (MCP) server for a bike-rental company. He isn't sure whether to build the server once at the top of the file, or where his shared API client should go.

The quality checklist in the mcp-builder skill's Node/TypeScript SDK v2 guide (anthropics/skills) settles both questions. `createServer()` should return a new `McpServer` on every call, with everything registered inside the function. Shared clients live at module scope, outside it.

```typescript
function createServer(): McpServer {
  const server = new McpServer({ name: "example-mcp-server", version: "1.0.0" });
  // register tools here
  return server;
}

serveStdio(createServer);
```

The function itself is handed to `serveStdio(createServer)` or `createMcpHandler(createServer)`, and behind `createMcpHandler` each request has its own server instance. Lukas moves his registrations into the function and leaves the API client at the top of the module.